**Q: My Claude Managed Agents vault credential has a trailing slash on its MCP server URL and my agent's config doesn't. That shouldn't break the match, right?**

Right. A vault credential's `mcp_server_url` must point at the same server as the agent's `mcp_servers[].url`, but the two URLs are normalized before they are matched. Differences in host case, a default port or a trailing slash don't matter.

Other differences do matter. A different path, a different subdomain or a non-default port prevents the match. The CMA API reference in Anthropic's launch-your-agent skill gives the example of `…/sse` versus `…/mcp`, which will not match. When comparing your two URLs, check the path, subdomain and port.